**`anthropic_api_key` in Claude Code Action workflows**

The `anthropic_api_key` input of the Claude Code Action should always point to a GitHub Actions secret. The action's setup guide warns never to commit API keys directly to a repository, and it contrasts the two forms. The correct one references the secret:

```yaml
anthropic_api_key: ${{ secrets.ANTHROPIC_API_KEY }}
```

The wrong one writes the key as a literal in the workflow file, which exposes it:

```yaml
anthropic_api_key: "sk-ant-..."
```